**Why a reminder vanished after one round of tool results**

An operator tells Claude to double-check units, Claude calls a tool, and on the following request the instruction is no longer in what Claude reads. No human typed anything in between, but the tool output came back as a user message, and a user message made only of `tool_result` blocks counts. This is the intended behavior of a turn-scoped system message on the Claude API: a `role: "system"` message marked `clear_at: "next_user_message"` and sent under the beta header `mid-conversation-system-clear-at-2026-08-21`.